# Briefing: uses and risks of raw data flows in the Zoom Meeting SDK for Electron

**Subject.** The Zoom plugin, a partner-built Claude plugin in the GitHub repository `anthropics/knowledge-work-plugins`, helps developers plan, build and debug Zoom integrations. One of its Electron Meeting SDK examples, the Raw Data Pattern page, covers flows in which an application handles the frames or samples from streams that it has subscribed to.

**Overall assessment.** According to the plugin's page, this kind of flow is advanced, and it needs hardening.

**Why teams use it.** The page names compliance capture, quality monitoring and local AI processing as the three typical use cases.

**What can go wrong.** Three risks are listed, and two of them come with a stated condition.

| Risk | Where or when it arises |
|---|---|
| Performance overhead | If frame handling is not bounded |
| Sensitive data exposure | If raw buffers are not protected |
| Version mismatch | In native addon dependencies |

A raw buffer here is memory that holds raw frames or samples, and a native addon is a compiled module loaded by the application.

**Reading the two lists together.** The Raw Data Pattern page presents its use cases and its risks as separate lists and does not tie any risk to one particular use. A developer planning local AI processing on Electron is therefore shown the same three warnings, about unbounded frame handling, unprotected buffers and mismatched addon versions, as a developer planning quality monitoring.